**Who runs the search when Claude looks something up?**

*I've written custom tools for the Claude API before: Claude sends a `tool_use` block, my code does the work, I reply with a `tool_result`. For web search and web fetch, where's the handler I'm supposed to write?*

There isn't one. Web search and web fetch are server-side tools, meaning that they run on Anthropic's infrastructure rather than in your application. Web search lets Claude search the web, and web fetch lets it retrieve the content of a page.

Your part is to include the tool definitions in the request:

```json
[
  { "type": "web_search_20260318", "name": "web_search" },
  { "type": "web_fetch_20260318", "name": "web_fetch" }
]
```

From there, Claude handles the queries, the fetching and the processing of results automatically.